**Q: I wrote a Python function that crops and magnifies part of an image. Do I have to hand-code the back-and-forth where Claude asks for a crop and I send it back?**

No. The Anthropic Python SDK has a tool runner in its beta namespace, `client.beta.messages.tool_runner`, that drives this agentic loop. The Claude Cookbook zoom-tool notebook (published November 22, 2025) uses it that way: the runner calls your zoom function whenever Claude requests it, feeds the magnified crop back, and repeats. It stops when Claude answers, or after `max_iterations`, which guards against runaway loops.

```python
runner = client.beta.messages.tool_runner(
    model=model,
    max_tokens=8192,
    tools=[zoom],
    messages=messages,
    max_iterations=20,
)
final = runner.until_done()
```

Here `zoom` is your function decorated with `@beta_tool`. One exception applied at publication: the runner did not yet resume turns that ended with `stop_reason == "pause_turn"`.